A firm's technology lead supports three very different teams, one trading bonds, one trading digital assets and one trading event contracts, and each asks what it could realistically put to Claude. Anthropic's guide "The AI Investment Firm" gives an example for each, under its use case of answering cross-asset questions through market-data connectors.

A fixed-income desk can ask for bond relative value under a rate shock. A digital-asset desk can ask about funding rates and on-chain liquidity. An event-contract desk can compare pricing across venues.

All three follow the same method in the guide. The trader asks in plain language, Claude pulls prices through the market-data connectors, runs the calculations in code with the pricing tools, and writes up the result for the trader.